**I rewrote an early user message while chatting with Claude Sonnet 5.5 through the Claude API. My plan is to escalate to Claude Opus 5.5 next, and I figured the new model gets a clean slate. Right?**

It doesn't. An upgrade leaves an earlier edit in force. Preserved thinking ties every `thinking` block to the conversation that came before it, and the prefix check verifies that this earlier content has not changed. Claude Opus 5.5 reads Claude Sonnet 5.5's blocks, so it runs that check on them, and your rewritten message sits in front of them. In an observation from 2026-10-14, editing the first user message and replaying a Sonnet 5.5 or Haiku 5.5 block to Opus 5.5 gave a `prefix_binding_mismatch` drop. Any move up to a model that reads the earlier blocks carries the edit along.